A platform engineer routes Claude Code through Amazon Bedrock using an inference profile ARN that sits in front of a Sonnet model. After updating, he notices that Claude Code is sending a shorter set of system instructions than before and wonders why, since the model underneath has not changed.

The cause is a change in Claude Code 2.1.312. On Bedrock, Vertex, Foundry and Mantle, Claude Code now uses the shorter system prompt for any model name it doesn't recognize. Custom deployment names and inference profile ARNs fall into that group, even when they front Sonnet or Haiku. To keep the full prompt, he sets an environment variable:

```bash
CLAUDE_CODE_SIMPLE_SYSTEM_PROMPT=0
```

With that value set, Claude Code keeps the full system prompt for his inference profile.